**Which top-level fields show up in a Get External Key response?**

Before wiring up parsing code, I'd like to know what the JSON from `GET /v1/organizations/external_keys/{external_key_id}` roughly looks like on success.

The example 200 response for this beta Claude API endpoint, which returns a `BetaExternalKey` (a CMEK external key config), carries nine top-level fields: `id`, `attachment`, `created_at`, `display_name`, `geo`, `provider_config`, `type`, `updated_at` and `user_profile_id`. In that example, `attachment` and `provider_config` are nested objects, and the other seven are strings. The two timestamps look like `"2024-10-30T23:58:27.427722Z"`. The list describes what the example shows, so read it as a sample payload.